Nonprofits that want to work on grants from inside Claude have a dedicated entry in the Claude marketplace. According to that entry's own description, the integration becomes a native part of the user's AI workflow and acts as an intelligent partner, helping users find grants, win them and manage them faster without leaving Claude. The integration is Instrumentl, listed at claude.com/marketplace/plugins/instrumentl under the line "Find, evaluate, and manage your grants."